**Tracking run state without assuming an order**

Code that tracks dynamic workflow runs in a Claude Managed Agents session (beta) should accept several pause-and-resume cycles for one run, with running and idle events taking turns. It should also accept a run that first appears idle. This might happen when the session's budget has paused its runs and an in-flight model request starts another one. The new run may have no earlier `status_running`, so the first status the client sees for it is `workflow_run.status_idle`.